**Where to find Zoom's subscription and trial lookups**

Reading paid subscriptions, their change history and trials through the Zoom Commerce API takes five GET operations and no other HTTP method. `getAllSubscriptions` and `getAllTrialSubscriptions` return lists, `getSubscriptionDetails` and `getTrialDetails` return details, and `getSubscriptionVersions` returns changes or versions. The partner-built Zoom plugin for Claude, kept in anthropics/knowledge-work-plugins, groups these five in its rest-api skill's `commerce.md` file under the tag named Subscription.